Two squads at an event-ticketing company buy Claude through different clouds, one on AWS and one on Google Cloud. Both want agent commands to run on company servers, and the platform lead asks whether one plan covers both.

The feature is self-hosted sandboxes in Claude Managed Agents. It is in beta, with the beta header `managed-agents-2026-04-01`, on three platforms: the Claude API, Claude Platform on AWS, and Claude Models on Google Cloud (Anthropic managed).

The plans differ in the worker, the process on your servers that picks up sessions and runs their tool calls. On Google Cloud you write that worker yourself, and it calls the Environments Work endpoints, so that squad should schedule the engineering time. Neither squad can use an environment key generated in the Claude Console, because a worker on a cloud platform authenticates with that platform's credentials.